**Working with organization service accounts from Rust**

New service accounts come from `POST /v1/organizations/service_accounts`, and existing ones are listed with `GET` on the same path. For a single account, `/v1/organizations/service_accounts/{service_account_id}` accepts `GET` to read it and `POST` to change it, and `POST /v1/organizations/service_accounts/{service_account_id}/archive` archives it. Awaiting the list call returns `Page<ServiceAccount>`; creating, reading, changing and archiving each return one `ServiceAccount`. The Anthropic Rust SDK names these calls `create`, `list`, `retrieve`, `update` and `archive`, under `client.organization().service_accounts()`.

```rust
// ServiceAccountListParams -> Page<ServiceAccount>
client.organization().service_accounts().list(list_params).await
// ServiceAccountRetrieveParams -> ServiceAccount
client.organization().service_accounts().retrieve(retrieve_params).await
// ServiceAccountUpdateParams -> ServiceAccount
client.organization().service_accounts().update(update_params).await
// ServiceAccountArchiveParams -> ServiceAccount
client.organization().service_accounts().archive(archive_params).await
```